**`permission_policy` and its three options**

`permission_policy` is a nested block in the `anthropic_beta_agent` resource of the Anthropic Terraform provider, the resource that represents a Managed Agents agent. Its schema lists three optional nested attributes: `always_allow`, `always_ask` and `auto`. This set of three is repeated in the `write` tool config, in `agent_toolset_20260401.default_config` and in `tools.custom`, which defines custom tools.

```terraform
permission_policy = { always_ask = {} }
```